`/vendor-review` is a skill that ships with the Operations plugin for Claude Cowork. It evaluates a vendor through a cost analysis, a risk assessment, and a recommendation. For contract renewals, it comes already structured to diff two contract versions into a redline table, which lists the changes between them. It is also set up to turn usage data and comparables, such as comparable quotes, into negotiating leverage.